**Decision guide: matching a response to a change in a contact's situation**

The Contact Signals Interpretation Guide, part of the contact-research skill in the partner-built Common Room plugin for Claude, pairs many signals about a sales contact with a suggested response or an opportunity. The questions below follow its readings.

**Has the contact gone quiet?** The length of the gap decides the response. With no activity in 30+ days, the guide describes the relationship as cooling, and a gentle check-in is appropriate. With no activity in 90+ days, the contact is dormant and may need re-engagement from a different angle.

**Has the contact opened a support ticket?** The guide interprets this as friction on the contact's side and names the moment an "empathy opportunity."

**Has the contact's job changed?** Three cases are distinguished.

- A recent move to a new company opens a warm intro opportunity there. At the old company, the relationship may shift.
- A promotion at the same company signals growing influence, and the relationship becomes more valuable as a result.
- A title change to a decision-maker role calls for an upgrade to the relationship strategy.

**Is the contact's team growing?** New hires in the contact's team are the guide's marker of company expansion. It reads them as a sign that budget may be available and as an expansion opportunity.

Several of these readings are hedged in the guide's own wording. A dormant contact "may" need a different angle, the relationship at a former employer "may" shift, and budget "may" be available when a team is hiring.